**Running a hook in PowerShell**

*Windows user here. To get my Claude Code hook command to run in PowerShell, I have to set `CLAUDE_CODE_USE_POWERSHELL_TOOL` first, don't I?*

You don't need that variable, because hooks spawn PowerShell directly. Set the `shell` field on the command hook instead:

```json
{
  "type": "command",
  "command": "echo 'hook ran'",
  "shell": "powershell"
}
```

The field accepts two values. `"powershell"` runs the command in PowerShell, and `"bash"` runs it in Git Bash on Windows and in `sh` on macOS and Linux. If you leave it out, the default is `"bash"`, except on Windows without Git Bash installed, where it becomes `"powershell"`.

Once the hook sets `args`, Claude Code ignores `shell`, since the executable is then spawned directly with no shell involved.